**Claude Opus 5 on multifile and end-to-end coding**

Claude Opus 5 is at its strongest on difficult coding tasks, namely multifile features, larger refactors and end-to-end feature work. It performs best on them when the complete task specification arrives up front and the model is then left to run. The output is a completed task: Claude Opus 5 writes full implementations rather than leaving stubs or placeholders to be filled in later.